A platform engineer's team publishes an inventory table that another department relies on. The two groups want a written agreement about what the table provides, and he asks whether he can handle it from an AI assistant connected to the company's Collibra platform.

An agreement like this between data producers and consumers is a data contract. Collibra's MCP server, which connects AI assistants to an enterprise data intelligence platform, works with data contracts, according to its plugin listing in the Claude marketplace. The listing shows four data contract tools:

- `init_data_contract`
- `list_data_contract`
- `pull_data_contract_manifest`
- `push_data_contract_manifest`

The names cover initializing and listing contracts, plus pulling and pushing a contract's manifest. He can get the plugin from the "Add to Claude" link on the Collibra listing.